**How to turn interviews and articles into a deck with Claude Cowork**

This procedure uses Claude Cowork, available on paid Claude plans, to move from raw research material to slides that a colleague can see.

1. **Start the task.** In the message box, select "Cowork" and describe the outcome you want. If the box no longer shows "Chat" and "Cowork" options, you have the new Claude experience that combines the two, and some steps may look different.

2. **Ask for transcript analysis.** Cowork extracts themes, key points, and action items from interviews, meeting notes, or lecture recordings.

3. **Add outside research.** Claude can combine web searches, articles, papers, and your notes into one coherent report or summary.

4. **Request the deliverables.** Cowork creates slide decks from rough notes or meeting transcripts. If your own thinking sits in voice memos and scattered notes, it can shape those into a polished document too.

5. **Keep related steps together.** A multi-step task draws more of your usage than a quick question. When limits arrive sooner than you'd like, put related work into a single task, such as: "Extract themes and action items from these interviews, compare them with the articles, and build a slide deck." Open a new conversation for unrelated work, and check your consumption under Settings > Usage.

6. **Share the result.** A Cowork session cannot be shared with another person, so your colleague can't be given the session itself. You can, however, share individual artifacts that you created during it.